**My PDF is only 450 KB. I thought the Python Agent SDK's buffer was about 1 MB, so how can reading it overflow?**

File size on disk isn't what gets measured. The `max_buffer_size` option, 1,048,576 characters by default, caps the length of one message from Claude Code. When Claude reads a whole PDF with the Read tool, the tool result carries the file encoded as base64, and it carries that base64 twice. Because of the doubling, a whole PDF of about 393 KB or more can reach the default limit and trigger `CLIJSONDecodeError`, so your 450 KB file is in range.

Screenshots have the same doubling. A tool result containing a screenshot holds the base64 two times, whether it came from Read or from an MCP tool.